**Help > Troubleshooting > Show Logs in Finder** (named **Show Logs in File Explorer** on Windows) gives a Claude Desktop user a `.zip` file of logs. That file includes app log lines from both Claude Desktop on third-party (3P) and standard Claude Desktop, where users sign in to claude.ai. A diagnostic report likewise contains lines from both. The mode that the user is in when creating the file or report makes no difference to this.